In a mock job interview app, each candidate answer is a short paragraph, yet the fortieth Claude API request is far larger than the first. In one marathon session, Claude's feedback ended partway through.

Both symptoms follow from standard context window behavior. The context window, the text Claude can reference while responding, starts empty at 0 tokens. Each turn's input contains all previous conversation history plus the current user message, and each response becomes part of the next turn's input. Previous turns are preserved completely, so turn 3 carries the user messages and responses of turns 1 and 2. Once the conversation reaches the limit (1M or 200k tokens, depending on the model), that limit cuts off the turn's output.

The developer can follow the growth through each response's `usage` field and use server-side compaction, the primary strategy for long-running conversations.